**Q: My `spawn-runner` script for Claude Code launches an EC2 instance and then waits until the runner is up before exiting. Good practice, right?**

No, drop the wait. The hook must submit its work asynchronously and return without waiting for the runner to boot.

In Claude Code self-hosted environments (public beta, Team and Enterprise plans), the orchestrator is the process that boots runners on demand. It runs `${hooks-dir}/spawn-runner` once per spawn request, and the script has to return within `--hook-timeout`, which is 60 seconds by default. A hook still running when that timeout ends counts as a retryable failure, so the session backs off and is re-offered. Submit the instance request and exit 0. Boot time belongs in the separate `--expected-spawn-seconds` value.